**Requesting cited answers from a search result in Go**

Getting cited text back from a retrieval-augmented generation (RAG) request to the Claude API starts with a setting on the `search_result` block that carries the retrieved passage. With the Anthropic Go SDK, the boolean `true` is wrapped in `anthropic.Bool`, assigned to `Enabled`, and placed in the block's `Citations` field through the struct `anthropic.CitationsConfigParam`:

```go
result := &anthropic.SearchResultBlockParam{
    Source:    "https://docs.example.com/webhooks",
    Title:     "Webhooks",
    Content:   []anthropic.TextBlockParam{{Text: "Webhooks are delivered over HTTPS."}},
    Citations: anthropic.CitationsConfigParam{Enabled: anthropic.Bool(true)},
}
```